Gathering context, building something, and then verifying its own work takes time, and hard tasks that need these steps are the ones most likely to keep an individual Claude Fable 5 request going for many minutes at higher effort settings. Effort is the control that trades intelligence against latency and cost. For autonomous runs the scale can be hours. Teams adapting to Claude Fable 5 find these longer default turns one of the biggest changes they face.